Sofia, a QA engineer, often sends Claude Code a request and spots the mistake a second later, such as naming the wrong test file. She interrupts Claude, retypes the whole request, and is left with the abandoned attempt still sitting in the conversation.

A single key handles this since Claude Code 2.1.73, released on March 11, 2026. That release improved what the Up arrow does after you interrupt Claude: it restores the interrupted prompt and rewinds the conversation in one step. Sofia interrupts the response, presses Up, corrects the file name in the restored text and sends it again. The combined restore and rewind is the behavior that follows an interruption, so the order is to interrupt first and then press Up.